**Q: I've grouped my Claude agent's messages by content type and have character counts per group. The API usage gives one total, though. How do I get per-group token numbers that add up to it?**

Estimate roughly, then rescale. The Claude Cookbook's context engineering notebook approximates tokens per group as characters divided by 4, then multiplies each estimate by `api_total / total_est` so the sum matches the context size reported by API usage. In Python, with `buckets` mapping each label to a list of character lengths and `api_total` holding the reported context size:

```python
breakdown = {k: (len(v), sum(v) // 4) for k, v in buckets.items() if v}
total_est = sum(tok for _, tok in breakdown.values())
scale = api_total / total_est if total_est else 1.0
for label, (count, tokens) in breakdown.items():
    print(label, int(tokens * scale), count)
```

The `chars // 4` figure is only a rough estimate. Scaling keeps the proportions meaningful and the absolute numbers consistent with usage.